# Decision Guide: Which Command of Anthropic's Marketing Plugin to Use

Anthropic's Marketing plugin has seven slash commands. Start from the task at hand.

**You need a piece of writing.** Use `/draft-content` for blog posts, social media, email newsletters, landing pages, press releases and case studies. In the README's blog example, the user states type, topic, audience, key messages, tone and length. The draft has an engaging headline, an introduction with a hook, organized sections, SEO-optimized subheadings and a clear call to action.

**You need a series of emails.** Choose `/email-sequence`, which designs and drafts multi-email sequences for nurture flows, onboarding, drip campaigns and more.

**You need a plan.** Run `/campaign-plan` for a full brief with objectives, channels, content calendar and success metrics. The README's example supplies a goal, audience, timeline and budget range, and its brief covers objectives, audience segmentation, key messages, channel strategy, a week-by-week calendar and KPIs to track.

**You already have a draft.** Paste it after `/brand-review` to check it against your brand voice, style guide and messaging pillars. With a style guide configured in local settings, the check covers voice, tone, terminology and messaging pillars. Without one, the README says Claude asks about your guidelines or gives a generic review for clarity, consistency and professionalism.

**You want to compare rivals.** `/competitive-brief` researches competitors and produces a positioning and messaging comparison.

**You want to know how marketing performed.** `/performance-report` assembles key metrics, trends and optimization recommendations.

**You want to examine search engine optimization.** `/seo-audit` covers keyword research, on-page analysis, content gaps, technical checks and competitor comparison.